# Four Mistaken Beliefs About Claude Platform Workspaces

Workspaces divide a Claude Platform organization's API usage by project, environment or team. Each claim below is false, and the correction follows it.

**"A `null` workspace in a cost report means the data is broken."**
The legacy Usage and Cost API reports show `null` as the `workspace_id` for the default workspace. The Usage and Cost Analytics API reports that workspace's usage and cost under its `wrkspc_` ID. A dashboard that reads both APIs has to treat the two values as one workspace.

**"We can trim the default workspace's member list, or delete it once we have our own workspaces."**
No such list exists, because access to the default workspace follows each member's organization role. Every organization has this workspace, and it cannot be deleted, archived or renamed.

**"Any workspace can cap what each person spends in a month."**
Per-user monthly spend limits are supported in exactly one workspace, the Claude Code workspace, which holds the organization's Claude Code traffic. Claude Code usage also has separate rate limiting, and admins can cap its share of the organization's limits under Rate limits in the Claude Console.

**"Workspace Limited Developer locks a member out of session content."**
The role's restrictions apply to the Claude Console interface and leave the API untouched. In the Console, the member cannot open or start sessions, open memory stores, or manage deployments for Claude Managed Agents, and cannot download or delete files on the Files page. That helps prevent accidental viewing, but it is not a security control. The member's access through an API key or `ant auth login` equals a Workspace Developer's. In the Admin API, the role's name is `workspace_restricted_developer`.